**Q: Before I run it on my laptop, what can the agent in Anthropic's Simple Chat App demo actually do beyond talking?**

The agent in Simple Chat App, the Claude Agent SDK demo at `simple-chatapp` in anthropics/claude-agent-sdk-demos, has access to eight tools: Bash, Read, Write, Edit, Glob, Grep, WebSearch and WebFetch. The SDK is integrated directly on the demo's server. Because the agent's tools include Bash, file system operations and web requests, the README recommends that a production version move the SDK into a separate container or service for better security isolation. The README also notes that the demo lacks authentication: "Currently anyone can access any chat."